**Questions and answers: Claude Code variables that hold a name or a label**

*Which variable sets the model that a new Claude Code session starts on by default?*
`ANTHROPIC_DEFAULT_MODEL` does. It needs Claude Code v2.1.236 or later.

*What does `ANTHROPIC_MODEL` hold?*
Its value is the name of the model setting to use.

*Does `ANTHROPIC_PROFILE` select a model?*
No, it concerns authentication. It names the Anthropic profile that Claude Code authenticates with, such as a profile created by `ant auth login` or by signing in to a Console account without an API key.

*The `/model` picker shows a raw model ID for my pinned Opus model. Why?*
A pinned model is one whose ID you assigned to an alias such as `opus`. With no display name set, the picker row shows the model's name if Claude Code recognizes the pinned ID, and it falls back to the pinned ID if it does not. Set `ANTHROPIC_DEFAULT_OPUS_MODEL_NAME` to choose the text. `ANTHROPIC_DEFAULT_SONNET_MODEL_NAME` and `ANTHROPIC_DEFAULT_HAIKU_MODEL_NAME` do the same for pinned Sonnet and Haiku models.

*Where does the text beginning `Custom Haiku model` come from?*
That is the default description for a pinned Haiku model whose `ANTHROPIC_DEFAULT_HAIKU_MODEL_DESCRIPTION` is not set. A pinned Opus model without `ANTHROPIC_DEFAULT_OPUS_MODEL_DESCRIPTION` gets a description that begins `Custom Opus model`, and a pinned Sonnet model without `ANTHROPIC_DEFAULT_SONNET_MODEL_DESCRIPTION` gets one that begins `Custom Sonnet model`.

*How do I replace both labels for a pinned Opus model?*
Add the two variables under the `env` key of a `settings.json` file:

```json
{
  "env": {
    "ANTHROPIC_DEFAULT_OPUS_MODEL_NAME": "Planning model",
    "ANTHROPIC_DEFAULT_OPUS_MODEL_DESCRIPTION": "Pinned Opus for design work"
  }
}
```